`mcp.private_hostnames`, the setting in self-hosted Claude Managed Agents that permits a Model Context Protocol (MCP) hostname to be reached at a private address, should contain only names whose DNS records you control. Whoever controls the records for a listed name can point your server at other private addresses in your network.